"Token refresh failure" is the first row of the fallback matrix in the Zoom plugin's distributed meeting architecture, published in anthropics/knowledge-work-plugins. The fallback matrix is a table that pairs each failure with a primary response and a fallback. For a failed token refresh, the primary response is to retry the token exchange. The fallback has three parts: fail fast, raise an alert, and pause new meeting-create requests.